**Delete the old Secret if you replaced it** is step 4 of the cleanup after a Claude Enterprise MCP tunnel domain or ID correction, and it concerns Helm. The old Secret is the one whose name you recorded from `tunnel.connectTokenSecret`. Delete it only if you stored a new connect token during the correction. The `mcp-tunnel` Secret is not a target of this step and must be kept; an install with another install name uses that name in place of `mcp-tunnel`.